A cloud session that pushes to your pull request doesn't necessarily stop Claude Approvals from counting you as an author who fills a seat, one of the required approvers, without approving. You can still count on a pull request that you opened if the cloud session made and signed the latest commit and pushed it with your github.com account. The exception is a pull request that changes a protected file, one that controls how pull requests are reviewed, such as the policy file. As for any author, you need write access and a `seats` set that includes you.